**I've got a skill set up through the Claude API beta, and I think I can pull a specific version's content back down as a zip. Am I remembering that correctly, and how do versions work in general?**

You are. Download Skill Version Content returns a skill version's content as a zip archive, and it is a GET on the version's path with `/content` appended. The rest of the version endpoints use two paths. On the `versions` collection, POST creates a version and GET lists the versions. On a single version, GET reads it and DELETE removes it.

```
POST   /v1/skills/{skill_id}/versions
GET    /v1/skills/{skill_id}/versions
GET    /v1/skills/{skill_id}/versions/{version}
DELETE /v1/skills/{skill_id}/versions/{version}
GET    /v1/skills/{skill_id}/versions/{version}/content
```